A cloud infrastructure engineer runs workloads on more than one cloud. When Anthropic flags a message for his organization to review, he wants to trace which cloud account the call came from.

Anthropic's beta Compliance review API attributes each message to an actor, and one of the actor types is `BetaComplianceReviewFederatedActor`, the federated actor. For that case the API defines `BetaComplianceReviewFederatedActorProvider`, which is the cloud account that a federated actor called from. Two variants exist:

```
BetaComplianceReviewFederatedActorProvider = BetaComplianceReviewAWSProvider or BetaComplianceReviewGCPProvider
```

His script distinguishes `BetaComplianceReviewAWSProvider` from `BetaComplianceReviewGCPProvider` to tell whether the calling account was on AWS or on GCP. The provider type describes federated actors, so he looks for it when the message is attributed to a federated actor.